Two different situations look identical to a client of the beta project tag endpoints: in both, the response is the same `404` error. In one, the claude.ai project was deleted. In the other, the project keeps its tags but is usable only from registered trusted devices, and an Admin API key has no tie to a device. There is no API that lists projects in this state. The second case is protection with trusted devices, which applies to projects in the new projects experience.